A construction firm owns excavators, office laptops and some intangible assets, and its staff accountant, Hye-jin, must spread their cost over the fourth quarter and charge it to the departments that use them.

In Anthropic's finance plugin, the journal-entry skill handles this with the `fixed-assets` type, which records depreciation and amortization for fixed assets and intangibles:

```
/je fixed-assets 2024-Q4
```

The skill starts from the fixed asset register or depreciation schedule. Period depreciation is calculated by asset class and by method, and the methods it names are straight-line, declining balance and units of production. That lets Hye-jin's excavators and laptops each follow the method of their own class. The entry debits depreciation expense by department or cost center and credits accumulated depreciation. The skill gives no financial advice, so a qualified financial professional should review the entry before posting.